**Briefing: the Azure MCP Server plugin**

Azure MCP Server is a plugin listed in the Claude marketplace on claude.com. Its entry, at https://claude.com/marketplace/plugins/azure-mcp-server-7eab26, summarizes it in one line: "Provides Model Context Protocol (MCP) integration and tooling for Azure." An "Add to Claude" link on that page, which opens in a new tab, is how the listing offers the plugin to Claude users.

The summary names a protocol and a target. The protocol is the Model Context Protocol, abbreviated MCP, whose specification is published at modelcontextprotocol.io. The target is Azure and its services.

Two claims make up the longer description in the listing. The first concerns packaging and reads "All Azure MCP tools in a single server." By that account, the plugin gathers the MCP tools for Azure into one server instead of dividing them among several.

The second claim concerns how the server works and what it is for. The listing states that the Azure MCP Server implements the MCP specification, and it links to modelcontextprotocol.io for that specification. The stated purpose of the implementation is "to create a seamless connection between AI agents and Azure services." The word "seamless" is the listing's own description of that connection. In this arrangement AI agents are on one side, Azure services are on the other, and the server is what joins them.